**Direct Anthropic API connection. How do I choose where Claude Code's auto mode classifier runs?**

Set the environment variable `CLAUDE_CODE_AUTO_MODE_SERVER`. Claude Code 2.1.281 (September 23, 2026) changed it to also apply on a direct Anthropic API connection. The value `1` opts in to the server-side auto mode classifier, and `0` opts out of it:

```bash
CLAUDE_CODE_AUTO_MODE_SERVER=0 claude
```

Opting out has a cost: the local classifier then counts toward usage. The next release, 2.1.282 (September 24, 2026), made the server-side classifier the default on a direct Anthropic API connection when telemetry is off, and `CLAUDE_CODE_AUTO_MODE_SERVER=0` opts out there as well.